The prospect skill belongs to the partner-built Common Room plugin, kept in Anthropic's GitHub repository anthropics/knowledge-work-plugins at this path:

```
partner-built/common-room/skills/prospect/SKILL.md
```

It builds targeted lists of accounts or contacts using Common Room's Prospector, then saves the ones that fit to Common Room and to a segment. Its description names trigger phrases such as "build a prospect list", "show me companies hiring [role]", "qualify this attendee list", "score these domains" and "which of these leads fit our ICP", and it also covers any other list-building request.